Analyzing usage patterns while keeping user data protected is the job of Clio. People on Claude's Free, Pro and Max plans who want to understand that analysis can read about Clio at privacy.claude.com. There, the Consumers collection of the Anthropic Privacy Center explains it alongside a second article about how Anthropic protects Claude users' personal data.